**Design Note: Reach and Limits of Claude's Databricks Access**

The Databricks integration is built around Unity Catalog, through which Claude reaches an organization's internal data. That route opens three kinds of work in a Databricks workspace: analyzing databases, running custom business logic, and accessing unstructured documents.

**Combining sources.** Claude can draw on all three within one analysis, merging the results of database queries, vector searches (searches by meaning across indexed documents) and custom functions. Take an investor who wants to test a thesis. Claude might pull historical financial performance from the portfolio database, look through earlier due diligence reports on similar sector investments, and run the firm's proprietary internal rate of return (IRR) function to model expected returns. The work need not be planned as one pass, since Claude can examine initial results and refine later searches based on what it found.

**Sign-in.** For Claude.ai and Claude Desktop, the Databricks connectors authenticate through OAuth.

**Permissions.** Access is governed by the account that signs in. When a user signs in with their own Databricks account, Claude is limited to the data and functions that this account is permitted to use in Unity Catalog. The limit covers executing functions as well as accessing data. In the investment example, the user's account needs permission for both the portfolio tables and the IRR function before Claude can complete those parts of the analysis.